**Finding the retrieval builders, tool handlers and gate loop**

Someone who wants to study how Anthropic's MongoDB fraud-review agent retrieves data or handles its custom tools will not find that logic in the `mongodb_on_cma` helper package of the claude-cookbooks repository. The `requires_action` gate loop, the handlers for the custom tools and all four retrieval pipeline builders count as teaching code, so they are written directly in the notebook's own text. The notebook to open is the one for the cookbook "Fraud Review Agent with MongoDB Atlas and Claude Managed Agents".